**Three ways a Claude Managed Agents session gets extra help**

In Claude Managed Agents, an agent is a persisted, versioned configuration (model, system prompt, tools, MCP servers, skills), and a session is one run that references it. Three features extend what such a session can draw on, and each takes effect at a different moment.

The earliest is skill discovery. Skills do not have to be uploaded: they can live in a GitHub repository alongside the code. When a session starts, the skills in the `.claude/skills` directory at the repository's root are discovered. A team that already keeps its skills in the codebase can therefore let the session pick them up from there.

The second takes effect in the middle of a turn. A session can have an advisor, which the agent consults while it is working. The advisor is switched on inside the `multiagent` configuration with `advisor: {type: "enabled", model}`, and the `model` field names the model that plays the advisor. Consultation threads are part of how this feature works, and the advisor's output is delivered in one of two forms, plaintext or redacted.

The third runs in the background. With dynamic workflows, an agent launches a workflow run, in which many agents work through a job in phases. This is the feature for work on the scale of hundreds of documents or a long list of sources. Dynamic workflows are on for every team.

Ordered by timing, repository skills are found at session start, the advisor is consulted mid-turn, and a workflow run proceeds in the background.